Three recurring chores show what custom skills in Claude Code are good for. Gathering recent context can become a command that pulls 7 days of Slack, GDrive, Asana and GitHub activity into a single dump. Data work can go to analytics-engineer agents, which author dbt models, review code and run tests in dev. Hunting for duplicated code whenever a session ends is the job that the Claude Code team proposes for a command named `/techdebt`. These are ideas to build as your own skills, the reusable workflows stored under `.claude/skills/<name>/SKILL.md`.